Artifacts are interactive, editable content, such as code or documents, that Claude creates and displays alongside the chat. A frontend must be a single HTML file to render properly as an artifact. According to Anthropic's November 12, 2025 article "Improving frontend design through Skills," Claude in claude.ai at that time responded to a frontend request by building one HTML file with CSS and JS, a default behavior that limited the quality of its frontend artifacts.